**Q: Why does the EFS application process begin with checking limits? Won't the portal reject an ineligible organization automatically?**

Not necessarily. The Verification Portal, used on Claude Platform, Claude Platform on AWS, and Claude Models on Google Cloud (Anthropic managed), can take in an application from an organization that is unable to use what it applied for. With review lasting up to several weeks, confirm eligibility yourself first.

Two limits of Enterprise Frontier Safeguards (EFS, in beta) to check:

- EFS is restricted to your organization's internal use, unless Anthropic approves your company to offer it to your customers.
- EFS isn't available to an organization that has HIPAA readiness turned on.

Further limits cover other Anthropic access programs and protected health information.